# Design note: a personal channel for standing work with Claude Tag

**Goal.** Follow the billing migration and track my open threads without skimming Slack channels by hand, using Claude Tag (`@Claude` in Slack).

**Placement.** The work runs in a channel containing only me and Claude, not in a one-to-one DM. A channel uses the connections an admin set for it, and its usage bills to the organization. Two properties matter most for recurring work: Routines can post there on a schedule, and what Claude learns accumulates as channel memory that later threads build on.

**Saved behavior.** Formatting is set once, and later sessions in the channel start from it:

```text
@Claude remember for this channel: keep replies short, and format digests as tables
```

**Outward view.** Three announcement channels matter to me only a few times a month, so Claude watches them:

```text
@Claude watch #product-announce, #eng-announce, and #design-announce. Once a day, post here anything relevant to the billing migration. Skip days with nothing.
```

The message specifies channels and topic together so the watch stays useful, and it omits empty days so the channel stays readable.

**Inward view.** A weekly post reports where this channel's own threads stand:

```text
@Claude every Friday at 3pm Pacific, post a digest of this channel: what closed this week, what's still open, and what hasn't moved in five days. Skip anything with a ✅ reaction.
```

Five days is the concrete threshold that makes stalled work appear unprompted. A ✅ reaction marks an item as done and removes it from the digest. The timezone is written out because schedules run in UTC.